Developer-written `assistant` turns are valid history in the Claude Messages API. An application can compose an assistant reply that Claude never generated, place it among the earlier entries of `messages`, and follow it with a `user` message. One position is different. The last message in `messages` is a special case: an `assistant` message there is a prefill, meaning text that Claude continues, and whether a prefill is accepted depends on the model.